**Rating a conversation that used Google Drive or an MCP server**

A Claude Max user might work with a connector such as Google Drive, or with a local or remote MCP server, and then rate the conversation. The connector's raw content is not part of what Anthropic stores from that rating. Anything the user directly copied from it into the chat, however, may be included. This rule governs feedback data from the thumbs up/down button across Anthropic's consumer Claude products, including Free, Pro and Max.